**Decision guide: should a Claude-based classifier use chain of thought prompting?**

Chain of thought (CoT) prompting asks Claude to reason through a problem before it answers. The guidance and figures below date from the evaluation answers in the Claude Cookbook guide "Retrieval augmented generation", published July 2, 2024.

*First question: would a person need to think it through?* CoT fits a task that requires in-depth thinking of the kind a human would have to work through. A request that a person could sort at a glance does not meet that test. A request with several competing issues, where a person would have to weigh them before choosing a category, may meet it.

*Second question: can the application afford longer output?* The price of CoT is a longer response, and that added length may affect latency.

*Third question: which measurements will show the effect?* Two key metrics for a Claude-based classifier are the 95th percentile response time, which is the time within which 95 of every 100 requests finish, and the cost per classification. Recording both with and without CoT puts numbers on the trade.

One Claude classification example, for request routing, was reported with three values:

| Metric | Value |
|---|---|
| Accuracy | 89.01% |
| 95th percentile response time | 1.61 seconds |
| Average cost per request | $0.0004 |

These figures describe that one example. A team deciding on CoT can fill in the same three rows for each version of its own prompt, and keep CoT if the gain in accuracy justifies any change in the other two rows.